**Code review skipped: PR Steward's own push** is the title of the check run that appears on a GitHub pull request when Code Review skips a push made by Claude Code's PR Steward. Skipping is controlled by the **Skip reviews of Steward's own pushes** switch on the **Claude Ship** page. To get the skipped commits reviewed, post this comment on the pull request:

```
@claude review
```